**Q: Dual-era MCP client over HTTP, legacy server on the other end. What signal triggers the fallback, and how far back can it go?**

The client begins with a modern request, the `2026-07-28` style that carries version and capabilities in per-request `_meta`. A legacy server (Model Context Protocol revision `2025-11-25` or earlier) returns a `4xx` status without a recognized modern error body, and that is the signal. The client falls back to the `initialize` handshake, and possibly further to the deprecated HTTP+SSE transport. This combination works. Inspect the body before falling back, because the status alone isn't enough: a recognized modern JSON-RPC error such as `UnsupportedProtocolVersionError` identifies a modern server, and the client should then retry with a supported version.